An ID shaped like `drm_01...` identifies a memory-curation job in Claude Managed Agents. A Python program obtains one by sending a memory store ID, a list of session IDs, a supported model such as `claude-opus-5-6` and, optionally, steering text. The SDK method that accepts them and creates the dream (research preview on the Claude API) is `client.beta.dreams.create`.

```python
inputs = [
    {"type": "memory_store", "memory_store_id": store_id},
    {"type": "sessions", "session_ids": [session_a, session_b]},
]
dream = client.beta.dreams.create(
    inputs=inputs,
    model="claude-opus-5-6",
    instructions="Focus on coding-style preferences; ignore one-off debugging notes.",
)
dream_id = dream.id
```